The `data` property is where the result of `client.beta.sessions.events.list(session.id)` keeps its events in the Claude Managed Agents TypeScript SDK. After awaiting the call, which sits in the beta namespace, polling code iterates over `events.data` with an ordinary `for...of` loop. Each item exposes `event.type`, the kind of event, and `event.id`, its identifier.

```typescript
const events = await client.beta.sessions.events.list(
  session.id,
);
for (const event of events.data) {
  console.log(`${event.type}: ${event.id}`);
}
```